Moving around the current project in the Canopy app is organized under four headings. Roadmap, Backlog and Active Sprints fall under Planning; the Kanban view falls under Board; Burndown Chart, Velocity Chart and Sprint Report fall under Reports; Project Settings, Components and Labels fall under Project. The panel that lists them shrinks from 240px to an icon-only 60px in 200ms when toggled by Cmd+[ or the hamburger icon, and uses 20x20px Lucide React icons. It is the sidebar specified in prompts/canopy/BUILD_PLAN.md of Anthropic's archived repository riv2025-long-horizon-coding-agent-demo.